Leaving a user with only a "declined" notice is often avoidable on the Claude API. Models don't share one set of safeguards; each has its own, so a request stopped by a safety classifier on one model can usually be answered elsewhere. The developer accepts that the replacement might be less capable. Sending the same request on to another model after a refusal is called fallback.